`trigger_context` is the field of a deployment run that says what started it. When a Managed Agents deployment's cron schedule fired the run, the Claude API's beta List Deployment Runs endpoint (`GET /v1/deployment_runs`) returns `"type": "schedule"` and a date-time `scheduled_at`. That timestamp is the UTC instant at which the cron expression matched in the configured timezone, before jitter is applied. A manually started run has `"type": "manual"` instead.

```json
"trigger_context": {
  "scheduled_at": "2019-12-27T18:11:19.117Z",
  "type": "schedule"
}
```